**Q: What does Pratham's co-founder mean when he talks about "flipping" education?**

Madhav Chavan, co-founder of the education nonprofit Pratham, laid out the idea in Anthropic's customer story on Pratham. He argued for changing what children are asked: "Instead of asking children questions about the curriculum, ask them what they know."

In his view, that reversal could change the purpose of the whole system. Education could stop acting as a filtration mechanism and could instead offer differentiated pathways based on a child's interests and background knowledge. Chavan tied the possibility directly to AI, saying, "Before AI, this was not possible." He presented this as an outcome that could follow if the questions were flipped, and he did not describe it as something already achieved.